Earlier-turn thinking on the Claude API, meaning reasoning from turns that are already finished, is never counted toward `max_tokens`. Its other effects depend on the model. A model that keeps such blocks, like Claude Opus 4.7, holds them in the context window and bills them as input. A model that strips them, like Claude Haiku 4.5 by default, gives them no room in the context window, and they are not billed.